# Runbook for operators of a tool approval queue

Use this runbook when people answer waiting calls for Claude Managed Agents sessions (beta, header `managed-agents-2026-04-01`) with async tools. In these sessions the agent runs scripts, and a script's call can wait on you, for example for a confirmation.

**A waiting call should never run, and its tool is being retired.** On the primary thread, update the agent's tools and remove that tool. The server closes the call, the script gets an error and carries on, and the session may turn `running` although you sent no event. The close isn't always immediate. It can come only when the thread runs again, such as after your next `user.message`. Approving the call during that gap doesn't let it through.

**Someone answered a call that was already closed.** The answer changes nothing for that call. Expect a possible flicker, with the thread going `running` and then idle again. In a self-hosted sandbox, check separately whether the action happened, because a worker can execute a closed call, such as the next time it claims the session.

**The turn stopped, yet the idle event says `requires_action`.** After a stop, and with no message arriving, the thread idles once every script has either ended or needs an answer. The stop's own reason, such as `budget_reached` or `retries_exhausted`, appears only if no script is open. A waiting call replaces it with `requires_action`. An error that comes as the thread starts to run again is the exception to this sequence.

**A follow-up message returned a 400 error.** Check whether the session is at its budget. There, your next message is rejected, and new calls on the primary thread fail without producing events. A message accepted just before the cap isn't read until you raise or remove the budget, at the earliest.